**Update Workspace URL on Claude Platform on AWS**

Update Workspace on Claude Platform on AWS is called at a regional hostname rather than at `api.anthropic.com`:

```
https://aws-external-anthropic.$AWS_REGION.api.aws/v1/organizations/workspaces/$WORKSPACE_ID
```

`$AWS_REGION` stands for the AWS Region and is part of the hostname, between `aws-external-anthropic` and `api.aws`. `$WORKSPACE_ID` is the ID of the Workspace being changed. The path, `/v1/organizations/workspaces/{workspace_id}`, matches the one used with the Claude API at `api.anthropic.com`, and the request is a POST with a JSON body.